The `list` and `delete` methods of `client.beta().organization().claude_code().managed_settings().rbac_groups()` work on the Claude Code managed settings of RBAC (role-based access control) groups in the Anthropic Rust SDK. Both are beta methods. `list(RbacGroupListParams)` calls `GET /v1/organizations/claude_code/managed_settings/rbac_groups` and returns summaries as `Page<BetaClaudeCodeRbacGroupManagedSettingsSummary>`. `delete(RbacGroupDeleteParams)` calls `DELETE /v1/organizations/claude_code/managed_settings/rbac_groups/{rbac_group_id}` and returns `BetaDeletedClaudeCodeRbacGroupManagedSettings`.

```rust
// params: RbacGroupListParams
client
    .beta()
    .organization()
    .claude_code()
    .managed_settings()
    .rbac_groups()
    .list(params)
    .await
// returns Page<BetaClaudeCodeRbacGroupManagedSettingsSummary>
```